A gateway alias is an LLM gateway's own name for a model that it routes to. On a gateway that uses `gateway_api_format: anthropic`, Claude for Outlook accepts an alias only if it includes the whole Anthropic model ID of the supported model behind it, meaning Claude Opus 4.7 or later, or Claude Sonnet 5 or later. `prod-claude-opus-4-8` and `claude-sonnet-5-eu` both qualify. Outlook reads the model family and version from the ID, so the alias must keep both and write the version with hyphens.